Open Slack channels were the route by which one AI tool moved from team to team at Carvana, the online car retailer. When an investigation succeeded, the team involved shared it there, so that others could observe how the tool operated and spot further uses. Anthropic's Carvana case study describes this adoption as organic, and the tool in question was Claude Tag, the Slack-based AI agent.